**A rejected login that looks like an outage**

Marco put an authentication layer in front of his hotel group's rates MCP server. It challenges every unauthenticated request, `OPTIONS` included, and its error responses carry no cross-origin headers. Revenue managers using Claude for Excel on Microsoft Foundry can't connect.

Two CORS rules apply to an MCP server used as a connector in the Claude for M365 add-ins on third-party platforms. First, every response, including errors, must return this header, or `*` as its value:

```
Access-Control-Allow-Origin: https://pivot.claude.ai
```

Without it, the add-in can't tell a `401` from a network failure. Second, the server must answer the browser's `OPTIONS` preflight with a 2xx status without asking for credentials.

Marco exempts `OPTIONS` from the authentication check and makes that layer add the header to its error responses as well as to successful ones.